`pia-generation` is the Privacy Impact Assessment (PIA) skill of the `privacy-legal` plugin in Anthropic's `claude-for-legal` repository. A mitigation is a control that reduces a risk identified in the PIA, and the skill does not design one. In its own words, "It describes what needs mitigating; engineering designs the fix." Its contribution is to identify and describe the problem.